A team that holds its own key and bucket and answers No to the question about its end users has two fewer things to do for Enterprise Frontier Safeguards (EFS) on Claude Platform. It runs no eligibility check, and it skips the eligibility mark. Both conditions have to hold for this to apply. The route with these two omissions is the whole-application path, where a single approved user profile, used only with that key and bucket, covers all of the application.